Hikers upload trail-sign photos and stitched panoramas to a route-mapping app. Its developer sees two odd outcomes from the Claude API: large photos succeed but the returned boxes are misplaced, and a few enormous panoramas fail outright.

Both follow from how oversized images are handled. By default, the API downsizes an image that exceeds the model's native resolution rather than refusing it. Claude's coordinates then refer to the smaller image and need rescaling onto the original. That leniency stops at the API's request limits, which include 8,000 px on the longest side and a stricter per-image limit on many-image requests. Beyond them, the request fails with a validation error, so shrink the panoramas before sending.

Two cases are rejected instead of downsized: images that set `"transformations": {"oversized_image": "error"}`, and oversized `tool_result` images returned to the computer use and browser use toolsets.